The alternative Haiku system prompt is a block Anthropic provides for the Claude API's advisor tool (beta), which lets a faster executor model consult a higher-intelligence advisor model. It targets Haiku executors such as Claude Haiku 4.5 whose workloads are predominantly coding or write tasks. The block goes in place of the two standard suggested blocks, one covering when to call the advisor and one covering how to treat its advice.